A development manager at a pension fund's investment arm faces a large refactor that would tie up his small team for weeks. He wonders whether the work could happen while everyone is asleep, and how to keep it from spreading into places it should not or running up an open-ended bill. According to Anthropic's guide "The AI investment firm," refactors can run overnight as fleets of agents. Two conditions come with that in the guide: each agent works in an isolated workspace, and each has a budget cap. The guide presents this as part of modernizing legacy systems, where on every path the firm also runs old and new versions side by side to confirm that outputs match.